**Troubleshooting: an empty dictionary or a 400 from Claude structured outputs**

Structured outputs hold a Claude API response, or a strict tool's input, to a JSON schema. Two schema problems show up in very different ways.

**Symptom: a field is `{}` and nothing failed.** The field is a dictionary, declared as `dict[str, float]` in Python or `z.record()` in TypeScript. The Claude Python and TypeScript SDKs send such a field as an object that has no keys, so the result is `{}` and no error is raised. Either list the keys, or model the data as an array of `{key, value}` items.

**Symptom: Claude Opus 5.6 or Claude Sonnet 5.6 returns a 400.** Search the schema for a keyword that is not part of JSON Schema. OpenAPI's `nullable` and a custom `x-order` are examples, and on these two models either one causes a 400. The keyword may not be one you typed: it can arrive through Pydantic's `json_schema_extra`, Zod's `.meta()` or the schema of an MCP server. In strict tools (those with `strict: true`) and in raw schemas, the SDKs leave these keywords in place.

To replace `nullable` on those models, put null in the type list:

```json
{"type": ["string", "null"]}
```

When the field uses `enum`, `const` or `allOf`, use `anyOf` with `{"type": "null"}`:

```json
{"anyOf": [{"type": "string", "enum": ["open", "closed"]}, {"type": "null"}]}
```